**Runbook: a self-hosted Managed Agents session has stopped making progress**

Scope: Claude Managed Agents sessions on a self-hosted environment, operated with the TypeScript SDK (`client.beta.sessions`).

**1. Read the session's stop reason.** It decides which step applies.

**2. `idle` with `stop_reason: requires_action` and no error event.** Check whether a worker claimed the work item and then failed it; a memory-store mount error is one cause. If so, send an interrupt, which puts the work back in the queue for the next worker claim:

```ts
await client.beta.sessions.events.send(sessionId, {
  events: [{ type: 'user.interrupt' }],
});
```

This case is unusual, since an interrupt sent to a session that is already `idle` is normally a no-op.

**3. Do not nudge the session with a chat message.** `client.beta.sessions.events.send()` takes events whatever the session status, apart from two states: a call waiting on the client (`requires_action`) and a budget pause (`budget_reached`). There, only settle events such as `user.tool_confirmation`, `user.custom_tool_result` and `user.interrupt` are accepted, and `user.message` returns a 400. With async tools, a session waiting on the client usually accepts the message.

**4. `budget_reached`.** An interrupt will not help. The session accepts it, ignores it and never persists it, so its state stays as it was.

**5. Still running, but on work that should be cancelled.** The same `user.interrupt` call serves as the stop command. It overtakes any user messages waiting in the queue and forces the session to `idle`.

**6. Log every interrupt you send.** A turn cut short this way finishes with `stop_reason: end_turn`, exactly like a turn that ran to completion. No stop reason marks an interruption, so a loop that drains the stream can tell the two apart only from your own record.